The research-provenance skill belongs to the FXMacroData plugin for Claude. Provenance means the record of where information came from, and this skill preserves three kinds of evidence in macroeconomic research: source, revision and publication time. According to the plugin's marketplace listing, its uses include comparing releases, reviewing forecasts and studying historical availability.